One build per variant, read by every repeated eval run, gives a noise estimate that covers only half of the pipeline. Consider a Claude-powered app whose prompt generates a retrieval index once, after which all reps (repeat runs) query that same index. The reps and their confidence intervals show how much scoring wobbles on that fixed index. How much a regenerated index would differ gets just one sample, so no gate in the hill-climbing loop detects it, although it may exceed the scoring noise. This hidden term is build variance.